**Q: I removed the if-checks from my Claude Agent SDK loop and printed every message, and now there's startup info and internal stuff all over my console. Did I break something?**

Nothing is broken. That is what the unfiltered stream from `query` looks like in both the Python and TypeScript SDKs: raw message objects, including system initialization and internal state. Seeing all of it helps when you are debugging, but for everyday runs it is mostly noise. To get readable output again, put the filtering back and print just the text and tool names from assistant messages, plus the `subtype` of the result message.